**Refactoring an event router for Claude Managed Agents preview events**

A service routed Claude Managed Agents (beta) events by splitting each `type` at the dot and indexing each event by its `id`. Once the service opted in to live previews, the incremental text events on the stream, three of its assumptions stopped holding. These are the events that exposed them:

```json
{"type": "event_start", "event": {"type": "agent.message", "id": "sevt_01abc..."}}
{"type": "event_delta", "event_id": "sevt_01abc...", "delta": {"type": "content_delta", "index": 0, "content": {"type": "text", "text": "Here is the summary"}}}
```

**Every type has a dot.** Event names follow `{domain}.{action}`, with `event_start` and `event_delta` as the sole exception. The router now tests for those two names before splitting.

**Every event has an `id` and a `processed_at`.** Neither preview event has them. Each carries only the identifier of the event it previews, and that value is identical in all three places where it appears. A small Python function over parsed JSON normalizes the lookup:

```python
def correlation_id(event):
    if event["type"] == "event_start":
        return event["event"]["id"]
    if event["type"] == "event_delta":
        return event["event_id"]
    return event["id"]  # the buffered event
```

**Text deltas look like the Messages API's.** The existing branch for `content_block_delta` never fires. Preview text has `delta.type` equal to `content_delta`, so it needs its own branch.

The router's polling path needed no edits. `GET /v1/sessions/{id}/events` never lists the two preview events, because they are delivered only on the live stream.